**A secrets tool populates the connect token Secret for our Helm-installed MCP tunnel in Claude Enterprise. The old token is now revoked. Should I delete that Secret as cleanup?**

Leave it in place. Deleting an old Secret applies to clusters where a new Secret was created for the new token, which is the route for people who create the Secret themselves. Your route never makes a second one. The tool writes the new token into the existing Secret, you confirm the Secret holds it, and you restart the pods by changing `tunnel.tokenVersion` to any new value and applying the change. The switch is complete when no old pod is left and each new pod is Ready.

If other clusters did get a new Secret, delete the recorded old Secret there.